**Keeping schema embeddings between runs**

Embeddings computed in one run are available in the next because they are written to a pickle file, `./data/vector_db.pkl` unless another `db_path` is given. The file also holds the metadata and a JSON string of cached query embeddings. At initialization an existing file is read back, and a missing file means starting with two empty lists and an empty dict. In the Claude Cookbook's "Text to SQL with Claude" guide, published September 23, 2024, this startup logic is the `load_db` method of the Python class `VectorDB`.

```python
def load_db(self):
    if os.path.exists(self.db_path):
        with open(self.db_path, "rb") as file:
            data = pickle.load(file)
            self.embeddings, self.metadata, self.query_cache = (
                data["embeddings"],
                data["metadata"],
                json.loads(data["query_cache"]),
            )
    else:
        self.embeddings, self.metadata, self.query_cache = [], [], {}
```